**Question:** My incident timeline says Anthropic shut off Claude Sonnet 3.5 and Claude Sonnet 3.7 together in late October 2025. Can someone confirm before I publish it?

**Answer:** Correct the entry first, because two different things happened on October 28, 2025. Anthropic retired the Claude Sonnet 3.5 models that day, and all requests to those models began returning an error. For Claude Sonnet 3.7, Anthropic announced a deprecation on that date, which was a separate event from the Sonnet 3.5 retirement. An accurate line for your timeline would read: "October 28, 2025: Claude Sonnet 3.5 models retired, with requests returning errors; deprecation of Claude Sonnet 3.7 announced." The deprecation of the Sonnet 3.5 models had been announced earlier, on August 13, 2025.